**Worked example: joining muted, then starting audio and video**

Suppose a Windows C++ program has already initialized the Zoom Video SDK and holds it in a global pointer, `g_sdk`. The "Session Join Pattern" example in the partner-built Zoom plugin (Anthropic's knowledge-work-plugins repository) describes four ordered stages: initialize the SDK, add a listener, call `joinSession` with a JWT, and receive `onSessionJoin`. Three stages remain for this program.

The listener comes first. `MyDelegate` derives from `IZoomVideoSDKDelegate`, the interface through which the SDK delivers callbacks, and it is registered before the join request goes out.

```cpp
g_sdk->addListener(new MyDelegate());

ZoomVideoSDKSessionContext context;
context.sessionName = g_sessionName.c_str();
context.userName = g_userName.c_str();
context.token = g_jwt.c_str();
context.sessionPassword = g_sessionPassword.c_str();

context.audioOption.connect = false;
context.audioOption.mute = true;
context.videoOption.localVideoOn = false;

IZoomVideoSDKSession* session = g_sdk->joinSession(context);
```

`ZoomVideoSDKSessionContext` carries the session name, the user name, the token (the JWT) and the session password, here taken from global `std::wstring` values. `joinSession(context)` hands back an `IZoomVideoSDKSession*`. A null pointer counts as failure. A non-null one leads the example to print "Join session initiated...".

At join time, audio is disconnected and muted, and local video is off. Media starts later, inside the callback:

```cpp
void onSessionJoin() override {
    g_inSession = true;
    IZoomVideoSDKAudioHelper* audioHelper = g_sdk->getAudioHelper();
    if (audioHelper) {
        audioHelper->startAudio();
    }
    IZoomVideoSDKVideoHelper* videoHelper = g_sdk->getVideoHelper();
    if (videoHelper) {
        videoHelper->startVideo();
    }
}
```

Each helper pointer is checked before use. `startAudio()` connects audio and `startVideo()` starts video, and the `g_inSession` flag records that the program is now in the session.